# Design note: how email-agent actions report their outcome

Action handlers in the email-agent demo, part of the anthropics/claude-agent-sdk-demos repository, are TypeScript functions that receive an `ActionContext` and return an `ActionResult`. Two example templates, the CEO weekly summary and the urgent-support labeler, use different reporting channels.

**Generated content goes into the conversation.** `context.addAssistantMessage(text)` injects text into the chat. The CEO summary posts its AI-written digest this way and also returns it as structured data:

```typescript
data: {
  summary,
  emailCount: emails.length,
  weeksBack
}
```

**Short status goes into a notification.** `context.notify(message, { type, priority })` is what the labeler uses, and the options depend on whether it found anything:

```typescript
context.notify(summaryMsg, {
  type: urgentEmails.length > 0 ? "warning" : "info",
  priority: urgentEmails.length > 0 ? "high" : "normal"
});
```

**Mailbox changes come with a refresh flag.** The labeler adds labels and stars, and its result carries `refreshInbox: true` next to `totalChecked`, `urgentFound` and `vipCount` in `data`. The CEO summary only reads email and leaves `refreshInbox` out.

**An empty result means something different in each.** With no CEO updates there is nothing to summarize, so that handler returns before any AI call:

```typescript
if (emails.length === 0) {
  return {
    success: false,
    message: `No CEO weekly updates found in the last ${weeksBack} weeks`
  };
}
```

The labeler treats the absence of matches as a completed check. It returns `success: true` with the message "No urgent support emails found".